**My plan is to store raw Security posture activities now and have someone "turn on OCSF" later. Is that how the mapping is meant to work?**

The mapping is a step that you apply yourself, ahead of storage. OCSF, the Open Cybersecurity Schema Framework, is an open schema for security events, and Anthropic's mapping describes how to convert Compliance API Security posture activities to it in your own pipeline. The intended order is to read the activities, map them, and then store them. The mapping uses OCSF 1.6.0. If your validator runs a different version, check each mapped attribute against that version, since later versions such as 1.7.0 and 1.9.0 treat some of them differently.